**Resuming a held tool call: which ID goes where**

To get a paused Claude Managed Agents tool call moving again, the client needs two things: the `id` of the event that announced the call, and a verdict of `"allow"` or `"deny"`. Unattended runs choose `"deny"`. Such pauses arise under the `always_ask` permission policy, or under `auto` if no determination came out. The ID goes into `tool_use_id` and the verdict into `result` of a `user.tool_confirmation` event, shown here as a Python dict for `client.beta.sessions.events.send`:

```python
confirmation = {
    "type": "user.tool_confirmation",
    "tool_use_id": event.id,
    "result": "allow",
}
```